The generated skill template kept by the data-context-extractor skill, part of the data plugin in Anthropic's anthropics/knowledge-work-plugins repository, lays out a company data analysis skill in nine sections. In order, they are SQL Dialect, Entity Disambiguation, Business Terminology, Standard Filters, Key Metrics, Data Freshness, Knowledge Base Navigation, Common Query Patterns and Troubleshooting. All nine follow the frontmatter and a top-level heading, `# [COMPANY] Data Analysis`.